**Q: I'd like a really simple message format for the Zoom Video SDK command channel, just plain strings. Is there a pattern I can start from?**

The sample delegate in the Zoom plugin's Windows command channel example, in Anthropic's knowledge-work-plugins repository, shows a simple string protocol. In `onSessionJoin()` it broadcasts a greeting to all participants with `m_cmdHandler->SendToAll(L"hello")`, where `m_cmdHandler` is the example's `CommandHandler` wrapper. A `ping` command is answered with `pong`, sent only to the sender. Prefixed commands are detected with `cmd.find(L"action:") == 0`, and `cmd.substr(7)` takes the text after the prefix as the action.

```cpp
if (cmd == L"ping") {
    m_cmdHandler->SendToUser(sender, L"pong");
}
else if (cmd.find(L"action:") == 0) {
    // Handle action command
    std::wstring action = cmd.substr(7);
    ProcessAction(action);
}
```

The delegate's `ProcessAction` method prints the action that it receives.